Employees at an accounting firm often paste screenshots of error dialogs into the internal IT help desk chat. The bot behind it runs Claude on Microsoft Foundry, and today it pipes each screenshot through a separate text-extraction library and forwards only the extracted words. Anything visual, such as a greyed-out button, never reaches the model.

The extra library can go. Vision, which lets Claude take an image as input, is available on Microsoft Foundry through the Messages API for all models. The developer places the screenshot in an `image` content block in the user message, alongside the employee's question, and keeps whichever Claude model the bot already uses. Supported formats are JPEG, PNG, GIF and WebP. Text in the screenshot should be legible and not too small, and an oversized image might be resized. The Messages API is the API listed for vision on Microsoft Foundry.